The decision tree in the Zoom plugin's Zoom Phone preflight runbook includes an entry for upgrades. If a data pipeline breaks after an endpoint or event upgrade, the runbook attributes the failure to missing v2/v3 field mapping. Its separate step on migration posture asks developers to confirm that a field-mapping adapter exists for old and new payload shapes. The plugin is a partner-built Claude plugin in Anthropic's knowledge-work-plugins repository.